**Smallest thing that counts as one eval case for a Claude app?**

A prompt string, and often that is the whole case. An eval case is one input example that you run through the app and then grade, and its contents are set by the flow's entry point: the function, endpoint or script that turns user input into the output you care about. If that function takes only the user's text, each case is only text. If it also takes a PDF or a user profile, each case carries those too. Don't force a schema onto the cases. Find out what the app actually consumes per request and give each case exactly what the entry point needs to run.